While building a podcast show-notes generator, a developer wants to see the HTTP response behind a Claude call as well as the message itself. He guesses at a method named `withRawResponse()` and cannot find it.

No such method exists in the Claude API PHP SDK. The HTTP response is reached through `->raw`. Calls made this way look a little different: in place of named arguments, the method takes a single array whose keys are the usual camelCase names, such as `maxTokens`.

```php
$response = $client->messages->raw->create([
    'model' => 'claude-opus-5-6',
    'maxTokens' => 1024,
    'messages' => [['role' => 'user', 'content' => 'Hello']],
]);

$message = $response->parse();
```

Here `$response` is the HTTP response, whose headers can be read. Calling `parse()` on it produces the normal result, so the generator's existing code for handling messages can continue from `$message`.